An Owner on a Claude Enterprise account who wants to decide by role who may use Claude Code cloud sessions or Remote Control can now do so. Anthropic's changelog on claude.com put it this way: "Owners can control access to Claude Code cloud sessions and Remote Control by role." The mechanism that provides this control is the Enterprise custom role, which the announcement said now covers both features.